**Briefing: the delegate in the Zoom Video SDK for Windows**

*What it is.* Events in the Zoom Video SDK for Windows reach an app through the observer pattern. The app writes a subclass of `IZoomVideoSDKDelegate`, and the SDK calls its methods as things happen. This briefing draws on the "SDK Architecture Pattern" guide of the partner-built Zoom plugin in anthropics/knowledge-work-plugins.

*The obligation.* The interface has 80+ callback methods, and every one must be implemented. A method the app has no use for is written with an empty body:

```cpp
void onError(ZoomVideoSDKErrors errorCode, int detailErrorCode) override {}
```

*Callbacks to know.*

| Area | Callbacks |
|---|---|
| Session lifecycle | `onSessionJoin`, `onSessionLeave` |
| Users | `onUserJoin`, `onUserLeave`, `onUserVideoStatusChanged` |
| Chat | `onChatNewMessageNotify` (text comes from `msg->getContent()`) |
| Screen share | `onUserShareStatusChanged` |
| Audio | `onUserAudioStatusChanged` |
| Errors | `onError` |

*Timing rule for video.* `onUserJoin` reports new users, but an app should not subscribe to their video there. Video is ready when `onUserVideoStatusChanged` fires. In that callback the app walks the user list with `GetCount()` and `GetItem(i)`, tests `user->GetVideoPipe()->getVideoStatus().isOn`, and for users whose video is on calls `user->GetVideoCanvas()->subscribeWithView(hwnd, aspect, resolution)`.

*Where share subscription happens.* A remote user's screen share is picked up in `onUserShareStatusChanged`, which hands the app an `IZoomVideoSDKShareAction`. The subscription call is made on that object:

```cpp
void onUserShareStatusChanged(IZoomVideoSDKShareHelper* helper,
                              IZoomVideoSDKUser* user,
                              IZoomVideoSDKShareAction* shareAction) override {
    shareAction->subscribeWithView(shareHwnd, ZoomVideoSDKVideoAspect_Original);
}
```